Several coordinators at a food bank share an admin panel that edits Claude's settings for Slack channels. Its developer assumes that a `409` will warn her whenever someone saved a change after the page loaded, so she treats it as protection against overwriting.

The panel runs on the Claude Tag API (beta, Claude Enterprise organizations only), where `409` covers a narrower case. Without an error code, it means that something else changed or removed the resource while the request ran. The panel should read the resource again and resend the change only if it is still needed. If the response has a code in `error.details.error_code`, that code identifies the cause instead.

A change that finishes between her read and her write does not cause a `409`. The status therefore won't alert the panel to a coworker's edit that completed before the save request started.